Tidying up caused the gap. An event planner had a Claude chat marked with a wedding's booking code, then filed it in the agency's shared "Vendor emails" project. From then on, the developer's per-booking cost sheet showed the new spend as unlabelled.

The sheet groups a Usage and Cost Analytics API report by `tags.claude_apps[<key>]`, which returns chat and session tag values (beta header `analytics-usage-cost-2026-08-24`). Usage in a project that had no value for the tag is reported with a `null` `tags.claude_apps` value. This holds even when the chat or session carried a value before it moved there.

"Vendor emails" has no booking code, so the usage inside it belongs in the `null` row, and that row is expected. When a tagged chat's later spend seems to vanish, check whether the chat moved into a project without a value for that tag.